# Glossary: networking terms for `limited` cloud environments

These entries apply to `type: cloud` environments in Claude Managed Agents (beta, header `managed-agents-2026-04-01`). An environment is the sandbox configuration that sessions run in. Field names follow the Python SDK.

**`limited` networking.** A mode of the `networking` object in which three fields govern outbound traffic: `allowed_hosts`, `allow_mcp_servers` and `allow_package_managers`. The two booleans start as `false`. Turning either to `true` adds destinations on top of whatever `allowed_hosts` names.

**`allowed_hosts`.** An array of bare hostnames or wildcard patterns. A scheme, port or path does not belong in an entry. Matching is strict: `example.com` covers that one host and misses `www.example.com`, while `*.example.com` covers all subdomains and misses the parent. Reaching both takes two entries.

**`allow_mcp_servers`.** Opens the MCP server endpoints configured on the agent. While it is `false`, a declared server whose host is absent from `allowed_hosts` makes session creation return a 400 error. Either listing the host or enabling the flag resolves it.

**`allow_package_managers`.** Opens a set of public registries and code hosts. It is required whenever the environment has a `packages` field, the list of packages installed before the agent uses the sandbox. Naming the registries in `allowed_hosts` is not a substitute, and the API answers that combination with a 400 error.

**Package manager hosts.** The set that `allow_package_managers` opens. It spans ten ecosystems: code hosting, Node.js, Python, Rust, Go, Java, Ruby, PHP, Ubuntu (apt) and containers. Anthropic maintains the list and may revise it. When an agent handles untrusted input, a successful prompt injection (instructions planted in content the agent reads) could use an allowed host to carry files out of the sandbox.